Priya, a freelance developer, finished a chat integration for a client's Zoom workspace on Friday. It ran cleanly on her laptop, but it stopped working once she moved it to the client's server, and she had no idea where to begin.

The Zoom plugin, a partner-built Claude plugin in Anthropic's knowledge-work-plugins repository, covers this in the deployment troubleshooting guide of its team-chat skill. Under the heading "Works Locally, Fails in Prod", it lists four causes for a Zoom Team Chat integration:

1. DNS or HTTPS misconfiguration.
2. Outbound calls blocked from the environment where the app runs.
3. Missing environment variables or secrets.
4. The wrong env file loaded at runtime.

Priya can take these in turn: check DNS and HTTPS on the server, test whether outbound calls get through, verify that every variable and secret is set, and confirm which env file the process actually loaded.